**Q: Our team defines its AWS resources in CloudFormation, and one newer project uses CDK. Am I right that the AWS Core plugin for Claude handles both?**

Yes. The AWS Core plugin, listed in the Claude plugin marketplace, includes skills to author infrastructure-as-code, meaning AWS resources that are defined in code, and its listing names exactly those two tools for the job: CDK and CloudFormation. Both of your projects therefore fall within what the plugin describes. Infrastructure authoring is one part of a wider aim, which the listing gives as building, deploying, and operating applications on AWS. Alongside the CDK and CloudFormation skills, AWS Core has skills for core services such as Lambda, API Gateway, and IAM, and for selecting and operating databases.